Before writing any automation, an administrator at a consulting firm wants to try making one team group from her terminal to see the whole exchange. Her firm is a Claude Enterprise organization, the only kind that can use the RBAC Groups API.

The Create RBAC Group endpoint of the Claude API can be called with curl. This request creates an RBAC Group named "Engineering":

```bash
curl https://api.anthropic.com/v1/organizations/rbac_groups \
    -H 'Content-Type: application/json' \
    -H 'anthropic-version: 2026-10-21' \
    -H "Authorization: Bearer $ANTHROPIC_API_KEY" \
    -d '{
          "name": "Engineering"
        }'
```

The key is read from the `ANTHROPIC_API_KEY` environment variable and sent as a bearer token in the `Authorization` header. The JSON body contains just `name`. A 200 response returns the new `RBACGroup` object, with `source_type` set to `"direct"`.